Nine questions on a sticky note make up the whole test plan for a Claude-based bird-identification helper. Its developer, a keen birder, wrote them from memory, and most concern rare owls that he finds fascinating.

Examples like these have a place in an eval, the inputs, runner and grader used to measure a Claude app. They rank third among input sources, behind production logs and behind bug reports or support tickets. Five to ten examples off the top of the developer's head are worth collecting, with a known weakness: they usually skew toward what is salient to that person instead of what is frequent in real use.

The sticky note therefore serves as a seed and not as the whole set. A first eval aims for fifteen to a hundred inputs, since with fewer than fifteen a single flaky case swings the score.